**Q: Our group is split between MacBooks and Windows laptops. Clinical Trial Forecast should run on either, right?**

No. The Clinical Trial Forecast skill in Anthropic's life-sciences repository needs Claude Science on Linux. Its README lists macOS as untested and says Windows is not supported, so neither of your platforms is the stated target. Two other requirements apply once you are on Linux. Delegation has to be turned on in Claude Science's session settings menu. You also need Python 3 with three packages installed: numpy, scipy and pandas. The skill installs nothing itself, and it is the model step that needs those three packages.